# Troubleshooting: 403 versus 400 from Claude for Government behind a tenant-restricting proxy

**Context.** Your proxy adds the `Anthropic-Allowed-Tenant-Ids` header, which lists the tenants permitted from your network, and direct API calls to Claude for Government are failing. The status and error code show whether the account or the header is the problem.

**HTTP 403, `tenant_restriction_violation`.** The accompanying message is `Access restricted by network policy. Contact your IT administrator.` The restriction is doing its job: the caller authenticated as a tenant that is not on the list. Compare the caller's tenant with the allowlist.

**HTTP 400, `tenant_restriction_header_invalid`.** The header itself is malformed. Claude for Government refuses such requests deliberately, so that a faulty proxy rule produces an obvious failure and does not silently admit everything. Inspect what the proxy is sending.

**Only some clients get the 400.** One cause to check is header duplication. A request with more than one `Anthropic-Allowed-Tenant-Ids` header is rejected, and this can happen when a client supplies its own copy and the appliance appends a second without removing the first. Ordinary traffic keeps working under an append-only rule, which hides the fault.

**Diagnosing an append rule.** Point the proxy's allowlist at a tenant ID you do not own. Then send a request from a test client that includes its own header naming your real tenant ID. A properly overwriting proxy yields 403, since only its value counts. A 400 shows that both headers arrived at the server. A 200 shows that the client's value got through, so the restriction was bypassed.